An operations engineer runs the server that gathers usage data for her agency. It sits on an internal subnet that staff laptops can't reach, and she assumes that data from the new Claude pane in Excel will be relayed to it by some central service.

Claude for Microsoft 365, the Office add-in in early access in Claude for Government, works differently. When a **Telemetry endpoint** is set in Claude for Government, the pane on each device sends its telemetry directly to that collector.

Two conditions follow. The collector must be reachable from users' networks, so her subnet rules need to change. It must also accept cross-origin requests, meaning requests from a page loaded from a different host. The origin to accept is the agency's Claude for Government host, which is the add-in's origin. Both points should be confirmed before deployment.